**Three workloads, one question: is a measured latency search the right tool?**

A platform group maintains three services built on the Claude API, and each owner has complained about slow responses. The measured search, a staged process that weighs many latency changes (levers) against an eval, has three entry conditions: an eval that covers the workload, a wish to compare many changes against one another, and a measuring budget that is approved or about to be.

*The invoice classifier* has no eval of its own, so the first condition fails. Its owner should try one change instead.

*The chat assistant* has a good eval, but its owner wants to test a single idea. The second condition fails, and trying that one change is again the fitting approach.

*The code-review bot* has an eval, a long list of candidate changes and a manager ready to fund measurement. It qualifies.

Qualifying does not mean testing everything against everything. Crossing each lever with every other lever would cost more than any real eval can bear, so the search moves through stages, and it does so workload by workload. If the classifier later gains an eval and meets the other conditions, it gets a search of its own.

For the code-review bot, the next step is a plan of about a screenful: what will run, in what order, for how long, the price as a range, and what the owner will have at the end, together with the levers in, the levers out, the budget and the cost limit per task. The manager then sets the measuring budget in dollars and in time, funding either the full plan or a smaller one that names what it drops. Should the work grow beyond that approval, the team returns with what still fits and what would be left out. When nobody can be reached, the plan is trimmed to fit and the report says so.